# Troubleshooting: a Cowork task won't start, run commands or write files

These entries cover Cowork (local mode), meaning local Cowork sessions in Claude Desktop on managed macOS and Windows computers. Cowork runs Claude Code on the computer, so a Claude Code managed setting written with the terminal in mind can be the cause. Look in the computer's `managed-settings.json` file or in the Claude Code policy from your device management tool.

**Symptom: no Cowork task starts.**
Check `allowedProviders`. Tasks start as usual when the list contains `anthropic`, and none start when it doesn't. Add `anthropic` to the list.

**Symptom: on Windows, tasks fail with "Sandbox required but unavailable".**
This failure occurs on Windows when `sandbox.enabled` is deployed together with `sandbox.failIfUnavailable`. Check whether the computer received that pair of keys.

**Symptom: the task starts, but Claude can't run shell commands.**
Read the `permissions.deny` rules. A rule that denies `Bash` and gives no pattern stops shell commands in Cowork too.

**Symptom: Claude can't write to a folder that the member connected.**
Look for `allowManagedPermissionRulesOnly`. With that key set, a Cowork task that asks before edits can't write to connected folders until an administrator adds allow rules for those folders.

None of these four causes applies if the Claude Desktop policy sets `requireCoworkFullVmSandbox` to `true`. Claude Code then runs inside Cowork's virtual machine and doesn't read the computer's managed settings.